**Q: Am I right that Claude Code only honors the screen reader setting from certain settings sources now? I want to know where to put it.**

You're right. According to the Claude Code 2.1.307 changelog, the `axScreenReader` setting, and the `CLAUDE_AX_SCREEN_READER` variable when it sits in a settings `env` block, were changed to apply only from three places: user settings, managed settings, or settings passed with `--settings`. Put it in one of those, because other settings sources no longer apply it.

Mind the version too. The change is listed under 2.1.307, but the entry says it has been in effect "since 2.1.305". If the setting stopped working for you on 2.1.305, check whether it was defined somewhere other than those three sources.